How does a Claude Managed Agents client learn the ID of an assistant message before any of its text exists? On a stream connection with live previews enabled through `event_deltas[]`, the server announces each previewed event as it begins. The announcement wraps the upcoming event's `type` and `id` inside a nested `event` object, so a client can set up an empty entry for a message such as `sevt_01abc...` ahead of the text fragments. The event that does the announcing is `event_start`:

```json
{"type": "event_start", "event": {"type": "agent.message", "id": "sevt_01abc..."}}
```